**`/etc/claude-desktop/managed-settings.json` on Linux**

`/etc/claude-desktop/managed-settings.json` is the root-owned file that holds Claude Desktop's configuration keys as JSON on Linux, where the app is in beta. The migration from a cloud provider to Claude Enterprise follows the same steps there, with the keys placed in this file. If the file doesn't meet the ownership and permission rules, Claude ignores every key in it. Each computer should also have an unlocked desktop keyring, such as GNOME Keyring or KDE Wallet, so that Claude can protect what it saves.